**Sending a numeric or boolean header from the Claude apps gateway**

To have the Claude apps gateway send a provider or proxy a fixed header whose value is `1`, `true`, or `false`, put the value in quotes in `gateway.yaml`. The quotes make YAML treat it as text.

```yaml
    headers:
      x-internal: "true"
```

Only printable ASCII is accepted, with no leading or trailing space. These rules apply to the values of an upstream's `headers:` map, which requires Claude Code v2.1.277 or later across all gateway replicas.